# Code review: a hard deadline on a streamed Claude API request

A developer using the `anthropic` Python SDK (2.2.0 or later) submitted a deadline check inside the event loop:

```python
for event in stream:
    if time.perf_counter() >= deadline:
        break
```

**Comment 1: the check runs only when an event arrives.** The Claude Cookbook's latency optimization notebook uses a watchdog, a timer thread that closes the connection when time is up, so the loop stops with an error.

**Comment 2: cancel the timer and distrust a late result.** Cancellation belongs in `finally`. If the deadline has passed afterwards, raise `TimeoutError`, because the watchdog may have truncated the reply.

**Comment 3: keep the timing marks.** Record the first `text` delta and the first non-empty `thinking` delta, collect the complete message with `get_final_message()`, then note the end time, which is time to last token (TTLT).

```python
start = time.perf_counter()
request["timeout"] = deadline - start
marks = {}
try:
    with client.messages.stream(**request) as stream:
        left = max(0.0, deadline - time.perf_counter())
        watchdog = threading.Timer(left, stream.close)
        watchdog.start()
        try:
            for event in stream:
                if event.type == "content_block_delta":
                    kind = event.delta.type.removesuffix("_delta")
                    if kind == "text" or (kind == "thinking" and event.delta.thinking):
                        marks.setdefault(kind, time.perf_counter() - start)
            message = stream.get_final_message()
        finally:
            watchdog.cancel()
        if time.perf_counter() >= deadline:
            raise TimeoutError
        marks["done"] = time.perf_counter() - start
except Exception as e:
    timed_out = isinstance(e, (anthropic.APITimeoutError, httpx2.TimeoutException))
    if timed_out or time.perf_counter() >= deadline:
        raise TimeoutError from None
    raise
```

**Comment 4: no second attempt after a timeout.** In the cookbook's `timed_stream()` helper, a request with a deadline that times out or overruns ends in `TimeoutError` without a retry. The helper pauses 10 seconds before retrying other errors, and it skips that retry when the pause would reach the deadline.

**Known gap:** a completely silent connection can outlast the deadline. It ends once no data has arrived for as long as remained when the request was sent.